**Q: Our team discusses bugs in channel threads all day. If we hook Linear up to Claude Tag, what do we actually get out of it?**

Once Linear is connected to Claude Tag, Claude can file Linear tickets and post status updates directly from a thread. Someone describes a bug in a channel, mentions `@Claude`, and asks it to open a ticket, without leaving the conversation. This works in any channel where the Linear connector is turned on, so the connector's reach decides where people can ask for it. An admin sets the connector up under Organization settings > Claude Tag > Claude's connectors, using a Linear API key created for Claude.